**Where to Go: Privacy and Security Questions About Claude Desktop**

These answers apply to the Claude Desktop application and to Claude Desktop on third-party (3P) mode, in which inference is routed through a provider such as Amazon Bedrock, Microsoft Foundry, or a compatible gateway.

**Does the app send anything to Anthropic without being configured to?**
It does. Crash reports and product analytics, together called operational telemetry, go to Anthropic by default. Prompt and response content is not included, and administrators can disable this telemetry fully through managed configuration or, for an organization managed from the Enterprise Admin Console, from that console.

**How does Anthropic handle the data that reaches it?**
Read the Privacy Policy at https://www.anthropic.com/legal/privacy, which describes Anthropic's handling of data it receives.

**Is there a threat model or a data-flow description I can review?**
The Anthropic Trust Center, https://trust.anthropic.com, makes security architecture, threat-model, and data-flow documentation available for Claude Desktop, with coverage of Claude Desktop on 3P as well.

**I think I found a vulnerability. Who do I tell?**
Report it through HackerOne, the platform Anthropic uses to manage its security program. The submission form is at https://hackerone.com/4f1f16ba-10d3-4d09-9ecc-c721aad90f24/embedded_submissions/new.